A temporary workaround exists for code that still edits earlier turns and so hits prefix check 400 errors on Claude Fable 5.2 or Claude Mythos 5.2. The Claude API can discard the invalidated thinking blocks and let the request proceed. This has a cost, as output tokens can rise once blocks are dropped, so the real remedy is removing the edit. To enable the stopgap, add the `thinking-binding-controls-2026-08-01` beta header and include this fragment in the request body:

```json
"thinking": {"block_binding": {"prefix_mismatch_behavior": "drop_block"}}
```

The full setting name is `thinking.block_binding.prefix_mismatch_behavior`.